**Can a nasty schema take down my MCP validator?**

It can if validation is unbounded. JSON Schema's composition keywords (`anyOf`, `oneOf`, `allOf`, `if`/`then`/`else`) and `$defs` make schemas expressive, but they can be expensive to validate. A malicious schema could exploit that cost as a Denial-of-Service vector against the validator.

For this reason, the Model Context Protocol (MCP) specification 2026-07-28 says implementations SHOULD apply reasonable bounds. Examples of such bounds are a maximum schema depth, a cap on the total number of subschemas, or a time budget for each validation. Composition keywords and `$defs` remain usable in MCP schemas; the recommendation concerns limiting the work that your validator will do on them.